After a merger, a moving company owns two Ruby services that call the Claude API. The estimate service uses the Anthropic SDK, and the scheduling service builds raw HTTP requests. The engineer wants Claude activity from both to appear inside the company's existing OpenTelemetry traces.

Claude API spans (a span is one recorded operation in a trace) can be linked to an application's traces in two ways, and each service needs a different one.

With the Anthropic Ruby SDK, make the call inside one of the application's own spans. That span then contains the SDK span, which contains the API span. Below, `tracer` is the application's tracer:

```ruby
tracer.in_span("estimate_move") do
  # ... call the Anthropic SDK ...
end
```

Without the SDK, whether over raw HTTP or another client, inject the active span's trace context into the request headers:

```ruby
OpenTelemetry::Trace::Propagation::TraceContext.text_map_propagator.inject(headers)
```